To learn when a member most recently used Claude during a chosen period, a Claude Enterprise administrator can call List User Activity in the Claude API (`GET /v1/organizations/analytics/users`) with a `read:analytics` key. Each row can name the latest UTC day, formatted YYYY-MM-DD, on which that person had any counted activity, considering only days within the requested window. An organization without last-activity reporting enabled does not receive this value at all. The field that carries it is `last_activity_date`.